A startup founder lets an intern explore the company's event data and dreads one careless query that scans everything and runs up the bill.

`maximumBytesBilled` in a BigQuery query job configuration addresses this. It is a hard cap: the job fails rather than exceed it. The reference file of the bigquery-api skill in claude-tag-plugins calls it "A cheap guardrail."

The field goes inside `configuration.query` on `jobs.insert`, and the reference's example writes the value as a quoted string:

```json
{
  "configuration": {
    "query": {
      "query": "SELECT ...",
      "useLegacySql": false,
      "maximumBytesBilled": "1000000000"
    }
  }
}
```

With this in the intern's requests, a query that would be billed for more than 1,000,000,000 bytes ends as a failed job. The founder picks whatever number fits the budget.